A message thread, the beta server-side conversation store in the Claude Messages API, is best-effort and short-lived. The API chooses a retention time whenever it stores a response, and developers have no way to set it. Plan on expiry 5 minutes after the most recently stored response. The API may pick a longer period, capped at 1 hour, and that period can vary between responses. A thread may also end before the 5 minutes pass.